Rosalind manages IT for a regional logistics company. For a year she has tracked the company's Claude API keys in a spreadsheet that developers are supposed to update by hand, and she no longer trusts it. She wants the list to come from Anthropic instead of from people's memories.

The Claude API has an endpoint for this, called List API Keys. It is a `GET` request to `/v1/organizations/api_keys`, and the full URL is `https://api.anthropic.com/v1/organizations/api_keys`. The endpoint returns the organization's API keys as a paginated list, meaning the results arrive one page at a time.

```bash
curl https://api.anthropic.com/v1/organizations/api_keys \
    -H 'anthropic-version: 2026-10-21' \
    -H "Authorization: Bearer $ANTHROPIC_API_KEY"
```

One exception affects her inventory: Admin API keys are listed only if she asks for them, through the `key_types[]` query parameter.